**Advisor tool and zero data retention**

The advisor tool, a beta Claude Platform feature that lets an executor model consult an advisor model mid-generation, is eligible for zero data retention (ZDR). Restrictions apply to Covered Models. These models, such as Claude Opus 5.6, require 30-day data retention unless the organization qualifies to use them with ZDR, and the requirement also holds when a Covered Model serves as the advisor.